**`{ "type": "default" }` in a channel's `sources`**

`{ "type": "default" }` marks a Claude Tag setting that no level (channel, workspace or Slack defaults) sets, so the built-in value appears in `settings`. An example channel response from the Claude Tag API, a beta for Claude Enterprise organizations only, has three such settings, excerpted here:

```json
{
  "settings": {
    "environment_id": null,
    "guest_policy": { "type": "restrict" },
    "reply_mode": null
  },
  "sources": {
    "environment_id": { "type": "default" },
    "guest_policy": { "type": "default" },
    "reply_mode": { "type": "default" }
  }
}
```